**Q: Connector upload and download counts are null on some rows in List User Activity. When does that happen, and how far back does the data go?**

Both `connector_file_download_count` and `connector_file_upload_count`, the counts of a user's completed connector file transfers, are counted from 2026-12-14. A date range that starts earlier covers only the days since then, so a range beginning 2026-12-01 omits the first thirteen days.

In responses from `GET /v1/organizations/analytics/users` (beta; Claude Enterprise plan, `read:analytics` scope), both fields are null in four cases:

- The organization has a customer-managed encryption key.
- The row is filtered by project.
- No covered day was measured.
- The value cannot be read for the request.

Treat null as a missing value rather than as zero transfers.